**Reviewing a PR that makes our `security_scan` tool async. The agent also has a `deploy` tool. Anything I should flag?**

Flag any place where the deploy relies on Claude waiting for the scan. With async tools on the Claude API (on a model that supports them), your application answers the scan call at once with a running result, meaning a `tool_result` with `"status": "running"`. While that call is still in progress, Claude can call `deploy` before the scan has passed.

The gate therefore belongs in your own code. For example, the handler for `deploy` can confirm that the scan passed before it does anything. Any other risky tool that depends on an approval or a check, such as a payment tool, needs the same enforcement in the application.